A museum technician has been handed a small M5Stack device with no notes on what is installed, and he wants one command that takes it from unknown to working. In the m5-onboard skill of the cwc-makers plugin, a fresh or unknown device follows the default path, run from the `onboard/` directory of a `moremas/build-with-claude` clone:

```
python3 scripts/onboard.py --apps buddy
```

As written, the command assumes a Cardputer-Adv. It runs detect, identify, flash and install apps from end to end. `onboard.py` is the main orchestrator: it drives the sub-scripts in order and handles the handoffs between them, which include waiting for reboots, capturing the MAC and reporting progress. The skill prefers calling `onboard.py` directly over stitching the sub-scripts together by hand, unless the user asks for a partial run.